**`wait` (Claude beta browser toolset)**

`wait` is an action in the browser toolset of the Claude beta Messages API that pauses for a given duration. The `duration` field is a number of seconds with a minimum of 0 and a maximum of 30. An optional `tab_id` names the tab to act on and defaults to the active tab when omitted.

```json
{
  "type": "tool_use",
  "id": "call_1",
  "name": "wait",
  "toolset_name": "browser",
  "input": { "duration": 5 }
}
```